A session can end permanently because of the sheer volume of its events after self-hosted Claude Managed Agents is upgraded from 0.16.0 or earlier. The risk applies once events reach hundreds of megabytes; as a yardstick, figure roughly 140 MB per 10,000 turns. Preventing it takes two steps together: give the servers more memory, and raise `limits.max_event_read_bytes` past the session's event size.